Zero data retention (ZDR) eligibility for fetching web content with Claude depends partly on the tool version. Web fetch is offered on every model and is ZDR eligible, subject to restrictions for Covered Models. Dynamic filtering, in which Claude runs code to filter fetched content, is the reason that `web_fetch_20260209` and newer versions are ineligible for Legacy ZDR and EFS ZDR by default. To disable that filtering, give the tool definition an `allowed_callers` value of `["direct"]`:

```json
{
  "type": "web_fetch_20260318",
  "name": "web_fetch",
  "allowed_callers": ["direct"]
}
```